**When a substituted Windows path has backslashes**

Backslashes in a path that Claude Code substituted for a plugin variable on Windows point to one of two kinds of hook: either it is written in exec form, or it runs through PowerShell, which Windows machines without Git Bash use as the default shell. Outside those exceptions, most substituted paths arrive with forward slashes, like `C:/Users/you/...`. The variables concerned are the `${...}` plugin path references: `${CLAUDE_PLUGIN_ROOT}`, `${CLAUDE_PLUGIN_DATA}`, and `${CLAUDE_PROJECT_DIR}`.